**Q: Why does it matter which Docker Compose host I run setup from? I assumed all hosts of a Claude Enterprise MCP tunnel were interchangeable.**

A: For setup they aren't: run it only on the first host. On an added host, setup can add a second certificate authority (CA) to the tunnel and replace that host's certificate.

The setup component writes two things to `data/`: its CA and the proxy's server certificate. When it finds a CA already in `data/`, it keeps that CA, which is why you keep the directory when running setup again.

If an added host needs its certificate back after losing `data/`, copy the certificate from the first host, unless you use your own server certificate.